No compliance scopes to select while making a key in claude.ai, or no **API** page to open at all? For a Claude Enterprise organization, check two things. First, confirm that you are signed in as the primary owner or an organization owner, since those roles can create the key. Second, confirm that the Compliance API has been turned on, and complete enablement if it hasn't. One of these two gaps is what blocks creating a Compliance Access Key.